**`computer_20251124` fails on Claude Fable 5.2**

*Computer use agent, Claude API. `computer_20251124` plus its beta header works on Claude Opus 5. Same request on `claude-fable-5-2` gives a 400. Bug?*

That's expected behavior. Claude Fable 5.2 responds to the earlier `computer_20251124` tool with a 400 error on every platform except Amazon Bedrock, so the Claude API is affected.

The replacement is the computer use toolset. Declare `computer_toolset_20260801` in place of `computer_20251124`, and update your agent loop for the toolset as well, since changing the declaration is only part of the migration. If you also run Claude Fable 5.2 on Amazon Bedrock, that is the one platform where this 400 error doesn't apply.